**Inputs review page: complete inputs and a clear question**

The inputs review page puts every eval input in front of the user in the `claude-api` skill's eval tooling. Each input is shown in full, together with its id and tags, and none is omitted or cut short. The page prints the question the user is being asked, along with how to respond: in chat, referring to inputs by case id.